**Q: Is it right that Invezgo lets Claude see whether foreign investors are buying or selling on the Indonesian exchange?**

That's right. Foreign flow is part of what the Invezgo connector for Claude covers on the Indonesia Stock Exchange (IDX), and its Claude marketplace listing describes it as "net buy/sell asing", using the Indonesian word for foreign. An example prompt from the listing is "Show foreign net buy for BBCA this week". Alongside foreign flow, the listing groups several other views of market movement: top gainers and losers, top accumulation, momentum and sector rotation.